How can you tell whether manual Claude Tag changes are currently being refused? Ask an organization owner to look at the **Advanced** tab of Claude Tag's **Slack** page in claude.ai, the same place where the owner enables or disables the restriction. Your pipeline cannot find out or flip it, since the Claude Tag API, a beta for Claude Enterprise organizations, has no endpoint for Claude Tag read-only mode.